It is late afternoon, and Mei, the solo developer of a budgeting app, has just shipped a feature. She wants the news to go out tomorrow morning on two networks, and she has a social media plugin installed in Claude Code but has never used it.

With the Postiz plugin, getting started takes two steps. First, she sets the `POSTIZ_API_KEY` environment variable. Second, she gives prompts in natural language.

A sensible first prompt shows what is connected:

```
List all my connected social media integrations
```

Her announcement then follows this example from the plugin's claude.com marketplace listing:

```
Schedule a post to LinkedIn and X for tomorrow at 9am announcing our new feature
```

One sentence is enough here because Postiz, made by Nevo David, supports multi-platform posting with a single command and scheduled publishing with precise timestamps.